**Q: Scope for changing a Zoom whiteboard's sharing settings?**

Use one of the two `whiteboard_share_setting` scopes. The relevant API is Update whiteboard share setting, and the classic OAuth scopes reference in the partner-built Zoom plugin for Claude (anthropics/knowledge-work-plugins repository) associates it with both of them.

`whiteboard_share_setting:write` is described as "View and manage your whiteboard sharing settings", so it concerns your own settings. `whiteboard_share_setting:write:admin` is described as "View and manage account's whiteboard sharing settings", so it concerns the account's. Update whiteboard share setting is the only API listed under either scope.